After each infrastructure rollout, a developer on an event-ticketing platform hunts for two identifiers and pastes them into a chat message for the backend team. The backend needs them to start work with the company's Claude agent.

Those two values are the agent ID and the environment ID, which a Claude Managed Agents session needs. The agent bundles a model, a system prompt, and tools, and the environment is where its tools run. With the Anthropic Terraform provider (beta), the configuration that creates both resources can expose their IDs as outputs. For an agent labeled `assistant` and an environment labeled `sandbox`, add these blocks to `main.tf`:

```hcl
output "agent_id" {
  value = anthropic_beta_agent.assistant.id
}

output "environment_id" {
  value = anthropic_beta_environment.sandbox.id
}
```

Each output reads the `id` attribute of its resource, so the ticketing team gets both values from the configuration that manages them.